Five internal requests serve as test cases for companies that use AI rather than build it. HR wants resumes screened ahead of a recruiter, a manager wants performance review notes summarized, customer support wants draft replies for human review, finance wants expense report anomalies flagged, and legal wants first drafts of NDAs. The user says whether each would be approved, conditional or a no. These are the deployer scenarios in the cold-start-interview skill of Anthropic's ai-governance-legal plugin (claude-for-legal repository), which matches its prompts to the company's builder/deployer profile.